**Decision guide: does the Fullstory plugin fit the task?**

Someone browsing the Claude plugin marketplace can check the Fullstory plugin against a task by asking a few questions.

*Is the information in Fullstory?* The plugin's job is to connect Claude to Fullstory, so it applies when the answers are to be drawn from that service.

*Does the question fall within what the plugin covers?* According to its marketplace listing, the plugin lets Claude query three things: session replays (playbacks of user sessions), behavioral analytics (analysis of user behavior) and customer experience insights (findings about customers' experience). A request about any of these matches the stated purpose.

*Is the work a matter of looking things up?* The listing uses the verb "query" for what Claude does through the connection. A task that consists of asking questions of Fullstory's replays, analytics or insights is the kind of task it describes.

*Does the plugin need a review before installation?* The listing at https://claude.com/marketplace/plugins/fullstory includes a "View source" link under "Plugin source", alongside the install option. It also reports the number of installs, shown as 266 at the time the listing was recorded.